**Q: How does an email-agent demo action get AI to read a message and then do something about it?**

Use the AI-powered email processing pattern from the action-creator skill in Anthropic's claude-agent-sdk-demos repository. The action's handler fetches the message with `context.emailAPI.getEmailById(emailId)`, then passes its content to `context.callAgent({ prompt, maxTokens })` for analysis. It uses the AI result to take an action, for example sending mail with `context.sendEmail`, and finally returns a summary. The skill sketches this for a bug report, with parts abbreviated:

```typescript
const email = await context.emailAPI.getEmailById(emailId);
const analysis = await context.callAgent({
  prompt: `Analyze this bug report: ${email.body}...`,
  maxTokens: 1000
});
await context.sendEmail({ to: "engineering@company.com", ... });
```

Here `context` is the `ActionContext` that each handler receives.